**Q: We opened a matter last week and there's barely any history. What kind of briefing should I expect from the claude-for-legal `matter-briefing` skill?**

Expect a short one. The skill, part of the litigation-legal plugin, says that when a matter was just opened and has thin history, the briefing is short "and that's correct." Its tone guidance to Claude is blunt: "This is not marketing. Say what's known; flag what's not." It closes that guidance with "Don't pad." Under these instructions, a brief document on a new matter reflects how little has been recorded, and the gaps are to be flagged rather than filled with extra text.